A front-end developer has a screenshot of a misaligned checkout button and wants Claude to work on it while she finishes something else. Until now she has kept a spare terminal tab open for each job like this.

Claude Code's agent view, in research preview, starts background sessions, which are full conversations that keep running without a terminal attached. She opens it from the shell:

```bash
claude agents
```

In the input at the bottom she types a prompt describing the bug, pastes the screenshot into it, and presses `Enter`. Pasting an image works for diagrams as well. The new session appears as a row.

She doesn't have to name it. A Haiku-class model writes a short label from the prompt. If the label doesn't suit her, she selects the row and presses `Ctrl+R`, and the new name appears on the row.